**Q: I'd guess you need a detailed technical spec before Claude Code can make a Figma plugin. Isn't that what Austin Lau at Anthropic wrote?**

He wrote no spec. The Anthropic growth marketer described his problem to Claude Code in plain language: "Claude, I'm working in Figma. I really want to be able to solve this challenge of this repetitive copy and pasting. Can you help me build a Figma plugin to help me solve my challenge?" According to Anthropic's January 2026 article, Claude then researched how best to build a plugin and what the limitations were, and it started prototyping. The process did involve some troubleshooting, after which Lau had a working plugin installed in Figma.